**Connecting Claude Code to a `wss://` endpoint**

An MCP (Model Context Protocol) server URL that begins with `wss://` needs a different route into Claude Code than an `https://` URL does. Describe the server as JSON with `"type":"ws"`, then either place the entry in `.mcp.json` or hand it to `claude mcp add-json`:

```bash
claude mcp add-json socket-server '{"type":"ws","url":"wss://mcp.example.com/socket"}'
```

JSON is required because `ws` is not a value that `claude mcp add --transport` takes. If you need OAuth, the `--transport` flag, or MCP events, use an HTTP server rather than a WebSocket one.